**Q: On one workspace's page in Claude Tag, some rows in the Auto-join channels table say "Org-wide". If I add a bundle to one of those, am I changing access for every workspace?**

No. A workspace's **Auto-join channels** table lists the organization's channel-name patterns alongside the workspace's own and marks them **Org-wide**. When you attach a bundle to an **Org-wide** pattern from the workspace's table, the resulting channel rule covers only that workspace's matching channels. The label describes the pattern, not the reach of the rule you just created.

To change the pattern itself, go to the **Slack** page, which covers every connected workspace. Attaching the bundle and editing the pattern both need an Owner of your Claude organization.